`thinking` and `tool_use` are two block types that can appear in the `content` array of a Claude Messages API response, in addition to `text` blocks. When the application continues the conversation, it puts that `content` into `messages` as an `assistant` message. During tool use, the `thinking` and `tool_use` blocks must go back just as they came. Appending the response's `content` whole and unchanged meets this requirement.